**Q: I want my connector's MCP tool to accept a PDF from a Claude user. Which server class should I build on?**

Use the low-level `Server` class from the TypeScript or Python MCP SDK. Claude sends files to a connector's tool through File Uploads and Downloads (`io.modelcontextprotocol/files`), an experimental MCP extension that is expected to have breaking changes. To receive an upload, your library must support MCP revision 2026-07-28 and let a tool return an `input_required` result carrying your own `_meta`.

Version 1.32.2 of `@modelcontextprotocol/sdk` supports neither uploads nor downloads. The class alone isn't enough: Claude transfers files only for connectors that people add from the Connectors Directory, so a server added by URL gets no files and sees no error.